Marek, a release engineer at an accounting software firm, has sent out a newer version of the team's Claude plugin. To find out whether it has gone live, he reopens the public listing every hour and notes the time in a spreadsheet.

The developer portal at claude.ai/directory/manage replaces the spreadsheet. Each new version of a plugin in the Claude directory can be followed through the scan, review, and publishing. Marek opens the plugin from **Submissions**; the status appears next to its name, and the card below says what happens next. While an earlier version is live, the status is **Published** and the card reports on the newer one, such as being scanned, waiting with a reviewer, or not passing. A newer version that doesn't pass leaves the live one unaffected. Review time isn't fixed. Anthropic's "Submit your plugin" page describes the stages.